# Code review: logging in a Python MCP server

This pull request adds a logging point to a Model Context Protocol (MCP) server written in Python.

```python
import logging

from mcp.server import MCPServer

logger = logging.getLogger(__name__)

mcp = MCPServer("reports")


@mcp.tool()
async def fetch_report(report_id: str) -> str:
    """Fetch a report by id."""
    logger.info("Fetching report %s", report_id)
    return f"Report {report_id} is ready."
```

**Timing of the change: approved.** Logging points belong in initial development, alongside the core functionality and basic tests with the MCP Inspector (the interactive testing UI).

**Structure: extend.** The `logger.info` line includes context through `report_id`. Please keep one consistent format across tools, add timestamps, and track request IDs.

**Errors: missing.** Once this tool does real work, log stack traces with error context, so that we can track error patterns and monitor recovery.

**Performance: missing.** Nothing here logs operation timing. The plan should also cover resource usage, message sizes, and latency.

**Sensitive data: watch as logging grows.** Sanitize logs, protect credentials, and mask personal information. More detailed error context should never end up containing a credential.

**Access control: include while debugging.** Verify permissions, check authentication, and monitor access patterns.

**Before merging:** the description mentions Inspector tests only. The second stage of the cycle, integration testing, is still open. Run the server in the target MCP client, monitor the logs, and check the error handling there.